Two different desktop extensions for Claude Desktop can't share a name. Before a Team or Enterprise plan Owner uploads a new custom extension with "Add custom extension", they should confirm that no existing MCP Bundle (MCPB, the .mcpb format) already uses the same one. The value to check is in the extension's `manifest.json` file, in the `name` field.